`anthropic.BadRequestError` is the Python SDK exception for a 400 error, and it is the only error that should move a fallback credit retry down to a simpler one. Fallback credit is the Claude Platform beta (`fallback-credit-2026-07-01`) that bills a refused request's retry on another model at cache read prices when it sends the refusal's token. A 529 error saying that redemption is temporarily unavailable is different: the token is kept, and the SDK retries the request.